Claude Sonnet 4.5 shares context awareness, the tracking of remaining context window during a conversation, with just one other model, Claude Haiku 4.5. Its status depends on the platform. On Anthropic-operated platforms the model is retired. Partner-operated platforms are not tied to that schedule and decide their own retirement timing. Anthropic's Model deprecations page gives the retirement date and the recommended replacement.